Receiving `schema_enforcement_failed` in the `stop_reason` field of a Claude Messages API response calls for two actions: discard the response, and leave its tool calls unexecuted. This value means that output requested through structured outputs or strict tool use did not match the schema. It occurs rarely and can be returned on models later than Claude 5.5.

```python
if response.stop_reason == "schema_enforcement_failed":
    # Discard the response; do not run its tool calls
    response = None
```